**Q: I switched Claude Code to Accept edits in my terminal, expecting no more prompts, but it still asks before some commands. Is something broken?**

Nothing is broken. Accept edits is a permission mode that removes prompts for a specific set of actions, not for everything. In this mode, Claude edits files without asking and also runs common filesystem commands such as `mkdir` without asking. For other commands that aren't read-only, Claude still asks for approval when you're outside a cloud session, which is why a local terminal session keeps prompting you.

If the same trusted command keeps coming up, such as `npm test`, you can allow it in `.claude/settings.json` so Claude stops asking about it each time.